# Code review: upgrading the Anthropic C# SDK from 12.1.0 to 12.26.0

The pull request changes one line in a .NET project file:

```diff
- <PackageReference Include="Anthropic" Version="12.1.0" />
+ <PackageReference Include="Anthropic" Version="12.26.0" />
```

**Comment 1: message format.** This jump crosses 12.3.0 (2026-01-29), which added Structured Outputs support for the Messages API and migrated the message format from `output_format` to `output_config`. Please search the service for `output_format` and move any use of it to `output_config`.

**Comment 2: deprecated models.** Three releases in this range flagged models. Version 12.8.0 (2026-02-19) deprecated `haiku-3`, 12.15.0 (2026-04-14) marked Sonnet 4 and Opus 4 as deprecated, and the target version itself, 12.26.0 (2026-06-05), did the same for Claude Opus 4.1. Our configuration still names Opus 4.1, so it needs a follow-up ticket.

**Comment 3: a replacement is within reach.** Support for `claude-opus-4-8` landed in 12.24.0 (2026-05-28), so 12.26.0 already includes it. That release also added mid-conversation system blocks and the `usage.output_tokens_details` field.

**Comment 4: response logging.** The description says we want to log HTTP details. Version 12.2.0 (2026-01-14) added access to raw responses, including `WithRawResponse` in the Foundry client, and helper functions for raw messages. Version 12.4.0 (2026-02-05) put common response headers on `HttpResponse`. Please use those features for the logging work.

**Comment 5: assembly naming.** Strong naming was also added in 12.2.0. Since our starting point of 12.1.0 predates it, run a full rebuild of the solution before merging.

Verdict: approve once comments 1 and 5 are handled.